**The simulator pane in Claude Code Desktop is making my Mac struggle. If I turn down the quality, will that skew how my app performs in testing?**

It won't change how the app runs. Check the **View** menu of the iOS Simulator pane, which is in public beta on macOS. If the menu lists **Frame rate** and **Resolution**, those settings tune the video stream that comes from the simulator, and you can lower either one when the pane strains your Mac. Both affect only how the pane displays the device.